**Q: I'm new to the claude-for-manufacturing plugin and trying to understand what one containment line in an NCR has to contain. What's mandatory, and who goes in the owner field?**

A containment entry in the plugin's nonconformance report (NCR) contract requires `location`, `qty`, `uom`, `checked`, `action`, `urgency` and `source_ref`. Urgency is one of `immediate`, `same_day` or `routine`. Nobody goes in `owner` yet: the field must be present, but its value is null, left blank for assignment. For customer locations `customer` is also required, with one entry per customer. The contract's worked example includes this entry:

```yaml
- { location: in_transit, qty: 60, uom: each, checked: true, action: "Intercept shipment SH-30244 at carrier.", urgency: immediate, owner: null, customer: "Example Aerospace", source_ref: "netsuite:shipment/SH-30244" }
```